An operations director at a diversified financial group has been asked which of his departments would benefit from an AI tool built around financial work. His list includes a private equity team, a hedge fund desk, the corporate finance department, an investment banking unit and the asset management arm. Claude for Financial Services is aimed at professionals who work with financial data and investment analysis, and its intended users cover each of these groups: investment analysts at private equity firms and hedge funds, corporate finance teams, investment banking analysts, and portfolio managers and asset managers. These people use Claude to help with research tasks, financial models and investment documentation, so the director can begin with the teams that handle the largest volumes of financial information.